The solo skill of Anthropic's math-proof plugin for Claude Code tells Claude to work in stages. Early in every message, before any long derivation, Claude is to write its current plan and the precise statement being attempted to `notes.md` in the run directory. It then reasons toward the next concrete intermediate result and appends that result as soon as it has it. The skill's principle: "Many short written steps beat one long unwritten one."